**`workspace_policy_violation`: which workspaces, which policies**

`workspace_policy_violation` is how Anthropic refuses an Enterprise Frontier Safeguards (EFS, beta) detach that clashes with organization policy. The Admin API request involved sets `safeguards_storage` to type `internal` and `human_review` to type `enabled`. It's refused for a workspace that keeps Sealed Safety Data when the policy either requires customer-owned storage or requires Anthropic Human Review to be off. The fix is a matter of order: edit the policy, then send the request.